Annoying, structured and repeatable are the three qualities Nick Benyo of Jamf recommends in a first workflow to build as a skill, and he says not to overthink the choice. Good candidates are high-value knowledge work with a checklist, inputs to collect, data to pull in and outputs to produce. He also suggests making full use of the interactive parts: the task list, the ask-question feature and the visible MCP calls. Benyo gave this advice to Anthropic for teams getting started with Claude Cowork.